A procurement manager needs a supplier agreement drafted, reviewed by legal and moved along, but the legal work seems to happen somewhere she cannot see or take part in.

Docusign described this gap on Anthropic's Claude for legal teams page: "Legal sits at the center of every agreement, but too often the work is disconnected from the rest of the business." Docusign said that with Anthropic it is bringing the power of the Docusign platform directly into Claude. By Docusign's account, this enables legal and cross-functional stakeholders, people outside legal such as the procurement manager, to create, review and move agreements forward using natural language.